A gift basket company takes payment on a page run by an outside provider. The developer's draft had the assistant fetch the payment link and paste it into its reply, and a colleague asked whether the assistant should just submit the order too.

Neither happens in the shopping agent of Claude for commerce, an open-source blueprint for commerce agents on Claude. The agent's part is to fill the cart and hand off to the company's checkout. Checkout stages a summary, and the customer confirms it in the app. No method on the agent's backend interface places an order or moves money.

For a hosted checkout like this one, the company's back end returns the checkout URL and the host renders it. The URL is never passed through the model, so the developer drops the paste-the-link step.